Between customer calls, a software startup founder types, "we need to hire a senior PM, fully remote, USD 160–180k". She has already given the title, the location and the pay, and she does not want a questionnaire that asks for them again.

The job-post-builder skill in Anthropic's small-business plugin treats asking again as a mistake. Its reference file `gotchas.md` uses this same message as an example, and marks it as bad when Phase 1, the skill's first phase, asks for role title, location and compensation anyway. The file tells Claude to extract those three details from the message, confirm them in a single sentence, and ask only for the fields that are genuinely missing.

The rule follows from the skill's requirement of "one focused clarifying question rather than a long form." The file adds that redundant questions break trust and slow the workflow.